**Browser is logged in as one user, Claude sign-in returns another**

*Our server ignores existing sessions when `idp_hint=claude` arrives and treats everyone as logged out. In testing, the browser was logged in as user A, but the Claude sign-in identified person B. Who gets connected?*

That choice is yours. In the beta flow where people sign up with Claude while adding your connector, treating a logged-in person as logged out is allowed, and a mismatch like this can follow. Decide which account to use, log the person in to it, and name it on your permission screen, where they allow Claude access. One thing is ruled out: don't store the `sub`, the identifier that you use to look up a person who signs in with Claude, on the account that the browser was already logged in to.